**Putting controls around a model: the Balyasny Asset Management approach**

Balyasny Asset Management (BAM), an investment firm, treats AI safety as a product and operating-model question and not as a one-time model-selection exercise. Chief AI Officer Charlie Flanagan laid out the practice in an interview Anthropic published on September 17, 2026. It can be arranged as a set of steps.

1. **Assume the model is not the control.** BAM places controls around it. The firm uses Anthropic's frontier models but builds most of the infrastructure in-house, including the execution harness, data access and review controls.
2. **Limit data and tools.** The firm applies approved data boundaries, tool-level permissions and least-privilege access, which grants only the access a task needs. Models can use only the tools and data sources approved for that user and task, and they cannot grant themselves more.
3. **Test under working conditions.** BAM evaluates a model alone and also in its agentic environment, using the same tools, files and requirements as its users. It checks planning, tool choice and use, evidence gathering and analysis, error recovery, checking of intermediate results and whether the deliverable is grounded. Numerical errors, missed coverage, unsupported conclusions and retrieval problems are specific failure modes it looks for.
4. **Probe before expanding.** Adversarial and failure scenarios are tested before access is broadened.
5. **Record and escalate.** Logging and traceability are in place, along with clear escalation paths for edge cases.
6. **Keep people accountable.** Material outputs get human review, and investment judgment and accountability remain with people.
7. **Do not tie authority to capability.** Flanagan said security did not fundamentally change with Claude Fable 5, because a more capable model receives no broader authority simply for reasoning or planning more effectively.